**Keep the token or drop it? A decision guide for fallback credit errors**

A refused Claude API request can come back with a credit token. Under fallback credit, a beta feature enabled by the `fallback-credit-2026-07-01` header, a retry on another model carries that token so that the conversation isn't paid for twice in cache writes. When the API rejects such a retry, the first question is whether the token is still worth sending.

**Keep it and resend unchanged.** `fallback_credit_token: redemption temporarily unavailable` says only that the token can't be checked right now. It arrives as a 529 `overloaded_error`, unlike the other token errors, which are 400 `invalid_request_error` responses. Repeat the identical request with the identical token before the token's 5 minutes run out. The SDK retries a 529 for you.

**Keep it if you have a clean copy.** `fallback_credit_token: invalid or malformed` means that the value was altered or truncated on its way to the retry. If the original value is still available, send it exactly as received. If not, retry with no token.

**Drop it because it is spent.** A token that came from a message thread is good for one use. A second attempt gets `fallback_credit_token: has already been redeemed; retry without it`, and the message itself names the remedy.

**Drop it because of where the code runs.** When the retry is sent by code inside a sandbox with limited networking, the answer is `fallback_credit_token: cannot be redeemed from a sandbox with restricted network access; retry without it`. Remove the token and send the request again.

Any 400 whose message lacks the `fallback_credit_token:` prefix isn't a token error at all. It comes from the fallback model's own validation.